**Q: I figured every entry under `sources` in the Claude Tag workspace update response has the same shape, so one loop handles them all. Correct?**

Not quite: `instructions` differs. In the example response of the Claude API's beta Update Slack Workspace endpoint (`POST /v1/organizations/claude_tag/slack_workspaces/{id}`), `sources` has one entry per setting: `enabled`, `environment_id`, `guest_policy`, `instructions`, `model` and `reply_mode`. Five of them are single objects with `slack_channel_id` and a `type` of `"slack_channel"`. The `instructions` entry is an array of such objects. Two of the six entries show the contrast:

```json
"model": {
  "slack_channel_id": "slack_channel_id",
  "type": "slack_channel"
},
"instructions": [
  {
    "slack_channel_id": "slack_channel_id",
    "type": "slack_channel"
  }
]
```

Your loop needs to treat `instructions` as a list and the other five as single objects.